**Questions and Answers on the Collibra Plugin for Claude**

*What is the Collibra plugin?*
It is a listing in the Claude marketplace that carries the tagline "Context and control for AI." At its center is Collibra's MCP server, which links AI assistants with the enterprise data intelligence platform that an organization runs on.

*Can an assistant learn what a table or column means?*
The listing says that the server retrieves semantic context for tables and columns. Two tools are named for this purpose: `get_table_semantics` and `get_column_semantics`.

*How does business language connect to actual data?*
Tracing business terms back to their underlying physical data is one of the capabilities that the listing states. `get_business_term_data` appears among the tools, and so does `get_measure_data`.

*How do those two capabilities differ?*
They start from opposite ends. Tracing begins with a business term and leads to the physical data beneath it. Semantic retrieval begins with a table or column and returns context about it.

*Does the server handle assessments?*
Three assessment tools are included: `create_assessment`, `edit_assessment` and `get_assessment`. Their names cover creating, editing and getting an assessment.

*How many tools does the listing show in total?*
It shows 24, of which the seven named above cover semantics, term and measure data, and assessments.